A Claude data export download link has a short life. It expires 24 hours after it's created, and it may work only once, so the file should be downloaded right away. An expired link can be replaced by repeating the export process. The exception is a link that was emailed because a personal account closed; in that case the export can't be repeated.